A consultant named Ingrid keeps an inventory of every connector her client adds to Claude, with the exact identifiers each one publishes. The client's events team has chosen one for Salesforce, and she needs the names spelled correctly.

The Claude marketplace listing for Blackthorn Forge MCP for Native Salesforce Event Management, Blackthorn's MCP server for Salesforce events, names four tools:

```
salesforce_sobject_create
salesforce_sobject_get
salesforce_sobject_update
salesforce_soql_query
```

Three share the `salesforce_sobject_` prefix and end in create, get and update. The fourth refers to SOQL, and Blackthorn describes its SOQL query tool as SELECT-only and LIMIT-enforced.

Ingrid should note that these four are fewer than the totals Blackthorn gives. The listing says Claude gets 94 tools across the event lifecycle, and its headline says "over 100 available tools."